Exchanging a GitHub OIDC token for a short-lived Anthropic access token depends on first obtaining the OIDC token, so a job that uses Workload Identity Federation with Claude Code Action has to allow that fetch. The default GitHub App authentication path carries this requirement as well. The setup guide's sample federation job additionally grants `contents: write`, `pull-requests: write` and `issues: write`. The line that permits the token fetch is:

```yaml
permissions:
  id-token: write
```